`owner` is a read-only nested attribute on each item of the Anthropic Terraform provider's `anthropic_beta_plugin_marketplaces` data source. It identifies the organization, or the member whose personal plugin marketplace it is. It contains two nested objects. `organization` covers a plugin marketplace the organization owns, and its schema lists no attributes. `user` covers one member's personal plugin marketplace and has a string `user_id`, the member's User ID.